# How to Find Missing Claude Code Metrics

Anthropic's GitHub repository `anthropics/claude-code-monitoring-guide` explains how to measure the return on investment (ROI) of Claude Code, using a Prometheus and OpenTelemetry (OTEL) setup to collect telemetry. Its file `troubleshooting.md`, titled "Claude Code Troubleshooting Guide", gives quick solutions for issues related to telemetry and ROI measurement, grouped under telemetry, installation, authentication, performance and metric collection. The first problem it treats is metrics that do not appear in Prometheus or Grafana after setup, and it gives four steps.

**Step 1: confirm that telemetry is enabled.** The guide begins with this variable:

```bash
export CLAUDE_CODE_ENABLE_TELEMETRY=1
```

**Step 2: test with console output first.** Set the exporter to the console, set the export interval and run a short prompt. You should see metric output in the console.

```bash
export OTEL_METRICS_EXPORTER=console
export OTEL_METRIC_EXPORT_INTERVAL=1000
claude -p "test"
```

**Step 3: check that the OTLP endpoint is accessible.** The OTLP endpoint is the address of your OTEL collector, and the guide tests it on port 4317:

```bash
curl -v http://localhost:4317
```

**Step 4: verify all required environment variables.** Print each one and compare it with the expected value:

```bash
echo $CLAUDE_CODE_ENABLE_TELEMETRY  # Should be 1
echo $OTEL_METRICS_EXPORTER          # Should be otlp
echo $OTEL_EXPORTER_OTLP_ENDPOINT    # Should be your collector endpoint
```

`OTEL_METRICS_EXPORTER` takes two values across these steps. It is `console` during the test in step 2, while the final verification in step 4 expects `otlp`.